**Making SCIM send Claude the same email as SSO**

The goal of the fix is for provisioning to deliver the address that login delivers, which in Microsoft Entra ID is typically `mail`. On a Claude Enterprise plan or Console organization using SCIM, leave the SSO/OIDC app and open the Claude SCIM app under Enterprise applications, recognizable by its Provisioning section. At Provisioning → Edit provisioning → Attribute mappings, review `userName` and adjust it if necessary, and change the Source attribute on the `emails[type eq "work"].value` row. Save the mapping, then run a full provisioning restart so existing emails update.